# Decision guide: Split or Unified media connections in Zoom RTMS

An app that receives live media over Zoom RTMS connects to a media server over WebSocket. The Zoom plugin in Anthropic's knowledge-work-plugins repository (`partner-built/zoom-plugin`) documents two layouts for those media connections in its RTMS connection reference.

| Question | Split | Unified |
|---|---|---|
| How many connections? | One per media type | One for all media |
| Where does it fit best? | Most use cases | Real-time audio+video streaming or muxing where sync matters |

**Does the app stream or mux audio and video together in real time, with synchronization that matters?** Unified mode is the plugin's recommendation for that case, since every media type shares a single connection.

**Is the app doing something else?** Split mode is described as the best fit for most use cases. Opening several sockets is supported: the RTMS media server accepts multiple connections that carry different media types.

## Naming the media you want

RTMS identifies kinds of media with `media_type` values, and the plugin's low-level connection example treats them as flags that can be combined. AUDIO is 1 and TRANSCRIPT is 8. Joining them with a bitwise OR gives 9, which the example places in its signaling handshake request:

```javascript
media_type: 9  // AUDIO(1) | TRANSCRIPT(8)
```

A single value can therefore request more than one kind of media. A value of 8 alone, used in the reference's transcript media handshake, names transcript only, while 9 asks for audio and transcript together.